Secret values stay out of the chat when Claude works with Control Plane, according to the plugin's Claude marketplace listing. Either Control Plane generates them or the user enters them in the Control Plane Console. Scope is also set by the user: whichever organizations are granted on connecting are the only ones that the Control Plane connector acts on.